Priya builds a customer help bot in Python and has given Claude a couple of functions it can ask her code to run. She now wants a say in when Claude reaches for them, and she has been looking for the place in the request to set that.

The setting is the `tool_choice` parameter in Claude tool use. It specifies how Claude should call the tools supplied in a request, and it goes into `client.messages.create` right next to `tools` in the Anthropic Python SDK:

```python
response = client.messages.create(
    model="claude-haiku-5-5",
    messages=messages,
    max_tokens=2048,
    tool_choice={"type": "auto"},
    tools=[web_search_tool],
)
```

Here `web_search_tool` is her tool definition and `messages` holds the user's question. The `tools` list says what is available, while `tool_choice` says how to use it. The value `auto` leaves the decision to Claude.